**I'm new to licenses and was skimming the third-party notices in Anthropic's anthropics/skills repo. I took Pillow's license to mean I can modify and share it for free with no strings attached. Is that right?**

The "free" part is right, but there are strings. The MIT-CMU License (HPND), as reproduced for Pillow 11.3.0 in THIRD_PARTY_NOTICES.md of anthropics/skills, grants permission to use, copy, modify and distribute the software and its documentation for any purpose and without fee. It attaches three conditions. The copyright notice must appear in all copies. Both the copyright notice and the permission notice must appear in supporting documentation. Finally, the name of Secret Labs AB or the author may not be used in advertising or publicity about distribution of the software without specific, written prior permission.